`read:compliance_activities` unlocks queries to the Activity Feed, the part of Anthropic's Compliance API that returns organization-wide activity events. The endpoint is `GET /v1/compliance/activities`. Access depends on the scope and not on a single key type, so any key carrying it qualifies. Both Compliance Access Keys (`sk-ant-api01-...`) and Console Admin API keys (`sk-ant-admin01-...`) are key types that work with the Activity Feed.